Credential deletion during removal of a Claude Enterprise MCP tunnel is done on every install of the tunnel stack. Each install is handled with its own cluster context, name, and directory. The purpose is to keep a new install from using the certificate authority (CA) again. Once no install uses the CA, delete any backup of these credentials as well.